**Same field name on both tools, so does `allowed_domains` do the same job for `web_search` and `web_fetch`? (Claude Managed Agents)**

The jobs differ. On `web_fetch`, the list is a security control: a URL that the agent fetches can carry data to the site it points to, so name only the sites the agent needs. On `web_search`, the list filters what comes back. Results, along with the page text they include, arrive only from the sites you list, which should be ones you trust to be accurate. The outbound direction isn't covered for search, because the query still goes to the search provider whatever the list contains. Managed Agents is in beta, and the recommendation is to set the list on both tools.